**How does billing work when Claude Enterprise's Auto router picks the model? Will it lower our costs?**

Each chat is billed at the standard rate for whichever model Auto selects. Auto is the model router, announced in beta on December 14, 2026, that chooses Claude Haiku 5.5, Claude Sonnet 5.5, or Claude Opus 5.5 for each new chat in the unified Claude experience. A chat routed to Haiku 5.5 is charged at the standard Haiku 5.5 rate, and one routed to Opus 5.5 at the standard Opus 5.5 rate. For that reason there is no single answer on savings: Anthropic says the effect on cost varies by organization.